A security architect at a research institute knows that busy people click through prompts. Reviewing an AI tool for scientists, he wants to know what technical protections exist below the prompts, and whether the agent starts running things the moment it gets a request.

Claude Science has a layer underneath its human-approval broker, the component that asks a person to approve actions such as code execution. According to Anthropic, that layer is an OS-level sandbox with allowlist-proxy network egress, SSRF (server-side request forgery) and DNS-rebind defenses, and seccomp hardening.

As for when work begins, plan mode is on by default in Claude Science. The agent drafts a step-by-step plan and waits for approval before executing, so a scientist sees the intended steps first without having to change a setting.